**Q: Where do I report harassment in claude-code-playground?**

The Code of Conduct of the GitHub repository anthropics/claude-code-playground says that abusive, harassing or otherwise unacceptable behavior may be reported to the community leaders responsible for enforcement, the maintainers listed in the repository's `CODEOWNERS` file, or to GitHub using its content reporting tools. The document makes two commitments about what happens afterward. It states that all complaints "will be reviewed and investigated promptly and fairly", and it obligates all community leaders to respect the privacy and security of the person who reports an incident.